**Q: I keep copying numbers out of Excel into a Claude chat, then pasting the results into PowerPoint. Surely there's a less clumsy way?**

There is: Claude for Microsoft 365. It brings Claude into Excel, PowerPoint, Word and Outlook as a sidebar, so you can analyze, draft and edit inside the document you already have open. It also lets you carry context from one app to the next, which addresses your spreadsheet-to-slides routine. You can analyze the numbers with Claude in the Excel sidebar and then bring that context along when you move to PowerPoint to draft the presentation.